**If session threads are "always on" in Managed Agents, I can skip the beta header, right?**

No, those are separate things. Session threads, the per-agent threads of a multiagent session, are always on in the Claude Managed Agents API. The feature is still in beta on every model, though, and requests require this beta header:

```
managed-agents-2026-04-01
```

Beta headers are how the platform gives you access to experimental features and new model capabilities before they become part of the standard API. Choosing a different model doesn't remove the requirement, because the beta status covers all models that Managed Agents supports.